Tunde sells payroll services, and his mornings go to getting ready for calls. Before each one he opens the customer record, rereads an email thread, skims last month's call recording and searches chat for what colleagues said about the account. He suspects the preparation takes longer than the calls.

Anthropic describes this pattern in "Building an AI-native revenue organization," published September 15, 2026. According to the article, sellers gather account context before every call from multiple systems: the CRM (the customer relationship management system), email, call recordings and Slack. Anthropic says that "can mean spending thirty minutes on prep for fifteen minutes of conversation," which is twice as long preparing as talking. The article's response is that individual reps can save time every day when they hand call prep over to Claude.